Yusuf, a customer support lead, finished importing his data and expected to start work at once, but his projects have no folders and his weekly scheduled task is switched off. An import into Claude Desktop on third-party (3P) leaves some setup for the user to finish.

On each project's page, Yusuf accepts the project's instructions. He copies his folders to the new device and adds them again with **Add** next to **Folder** on that same page; the import's last screen lists folders worth noting for this. Plugins, skills and scheduled tasks from an export file arrive turned off, so he turns on the ones he wants. Before turning on a scheduled task, he turns it off on the old device so that it doesn't run on both. Finally, he sets up his local MCP servers and reconnects his connectors.